**A huge conversation that fails twice in a row**

A long agent run on the Claude Messages API gets `thread_not_found`, so the client resends its full local history, `system` and `tools` included, and picks up from the new response `id`. That resend carries this field:

```json
"thread": {"type": "create"}
```

The following turn fails with the same code. A repeat at this point suggests the API may not be able to store the conversation, and size is one possible reason. The client should drop the `thread` field for it. The resend step is called a replay, part of message threads (beta).